The `active_seconds` field of the `session.usage` event in Claude Managed Agents measures how long a session has been active. A session can have several threads working concurrently, and any stretch of time in which they overlap is counted once rather than once per thread. Session runtime cost is priced on this figure, so `active_seconds` is the number to read when relating a session's running time to its cost.